**Where the checking happens**

A new hire on an infrastructure team is told that no agent can receive more network access than its signed maximum. She wants to find the exact places where that gets checked.

The openshell-policy architecture in anthropics/claude-quickstarts, for Claude Managed Agents sessions in NVIDIA OpenShell sandboxes, calls that maximum the ceiling. Two callers of `openshell-prover`, a solver that reasons over both policies, stand out.

First, `on-work.sh` with the dispatcher hook (`dispatcher/hook.sh`) has the prover show that a sandbox's starting policy is a subset of the ceiling.

Second, `agentpolicy grow` reads pending proposals, the agent's requests for rules, at the OpenShell gateway. It uses the prover to prove that each candidate is a subset of the ceiling when it approves or rejects them. Optionally, `grow` also uses a reviewer session on the Claude Managed Agents API.